Months after suggesting a small change to the course-enrollment tool, a university registrar sees the finished feature and barely recognizes it. Why did the result drift so far from what she asked for? Anthropic's AI-native SDLC playbook offers an explanation rooted in how traditional planning works. In its account, an idea passes through backlog entries, user stories, story points and refinement meetings before anyone can act on it. Ownership transfers at each handoff, so what reaches engineering is several steps removed from what the originator meant. The playbook's alternative removes those translations: the originator brainstorms with Claude and writes the result down as `intent.md`, a proto-spec in the originator's own terms that contains what is wanted, why, and under which constraints.